**With `auto_pager()` in the Anthropic Rust SDK, does each `try_next()` hand me a page or a single item?**

You get a single item. `auto_pager()` lets you read every item of a list, and the SDK requests more pages from the Claude API when they are needed. Listing models looks like this:

```rust
let mut models = client.models().list(ModelListParams::new()).auto_pager();
while let Some(model) = models.try_next().await? {
    println!("{}", model.id);
}
```

Each `try_next().await?` returns the next model, so the loop body works with one `model` at a time and has no page handling. Leave `auto_pager()` off and the list method yields a single page of results. The Rust SDK is in beta, and minor releases before version 1.0 can include breaking changes.